Find-and-replace looked like the fastest route for the developer of a board-game rules explainer built on Claude. She renamed the HTTP library in her requirements file and kept the old version bound, which left this line:

```text
httpx2>=0.27
```

That specifier belongs to a different package. `httpx2`, the HTTP library used by the `anthropic` Python SDK 1.x, is a maintained fork of `httpx` with its own version line, and that line starts at 2.0. A specifier copied from an old `httpx` pin, such as `>=0.27`, should never be carried over. The correct requirement is:

```text
httpx2>=2.0
```

Alternatively, she can match the version that `anthropic` resolved, running `pip index versions httpx2` to see the published releases. The entry belongs in her file because one of her modules imports `httpx2` directly; otherwise it arrives transitively with `anthropic`.